Staff can do more of the work they want to do when AI is aimed at tasks that are "annoying and painful" for them. For that reason, an organization deciding where to begin should look past whatever seems immediately shiny. This suggestion appears in Anthropic's Q&A on a pilot in Burkina Faso that used Claude to make offline dashboards from frontline health data, and it comes from Kristy Crabtree, who heads technology for programs globally at the International Rescue Committee (IRC).